**Q: Safest cleanup after the Claude API unlink endpoint answers 503? The customer may have relinked since.**

Send a revocation request to `auth.claude.com` for each `connection_id` that you had stored before the failed call. In Linked billing (Claude Platform OAuth, in beta), a `503` from `POST /v1/user_profiles/{id}/unlink` means it might have ended only some of the connections.

Revoking by ID works at any time, ends what's left, and doesn't touch a connection that the customer made since. POST this JSON to `https://auth.claude.com/v1/oauth/revoke`, with your own IDs and your app's client assertion JWT:

```json
{
  "connection_id": "ocon_01HV9Z",
  "client_id": "clid_01ABcDeFgHiJkLmNoPqRsTuV",
  "client_assertion_type": "urn:ietf:params:oauth:client-assertion-type:jwt-bearer",
  "client_assertion": "YOUR_CLIENT_ASSERTION_JWT"
}
```